**Why a resource link or one of its fields is missing**

A `resource_link` block from an MCP tool can be absent from what a TypeScript Agent SDK app receives: Claude Code discards the whole block if either its `uri` or its `name` is not a string. Optional values are treated more gently. A `size` that isn't a number of bytes, a non-string `title`, `description` or `mimeType`, or `annotations` that don't match `Record<string, unknown>` is simply left out, and the entry survives. These checks produce entries of type `SDKMcpResourceLink`, which needs Agent SDK v0.3.257 or later.